**Reading the stop reason: what a paused multiagent session does and does not tell you**

A stop reason is a short label, and in Claude Managed Agents (beta) two of them are easy to over-read when a multiagent session carries a session budget, a hard dollar cap on consumption priced at list rates.

*`budget_reached` on a thread does not mean that thread overspent.* Threads have no caps of their own. They all draw on one session-wide budget, to which each thread contributes at the rates of its own served model and advisor consultations contribute at the advisor model's rates. A thread that used little can pause because the others consumed the shared amount.

*`budget_reached` on one thread does not mean all activity has ended.* Pausing happens thread by thread. Another thread may still be finishing the request it had in flight.

*`requires_action` on the session does not mean the cap is untouched.* A pending ask outranks the cap, so the session shows `requires_action` if one thread is waiting on the client, even while a second thread sits at `budget_reached`. Answer the request as usual. The answer, such as a `user.tool_confirmation` or `user.custom_tool_result`, is a settle event, which closes existing work and is allowed at the cap. It is recorded without triggering a new model request.

*`budget_reached` does not always mean a higher cap will help.* If the session's usage has come to include a model with no list price, the platform can no longer measure spend against the budget and may pause with the same stop reason. An update that changes the budget is then rejected, and removing the budget is what resumes the session. A removed session budget cannot be restored.